Apart from your own team, one identity should be calling the encryption key that you attached to a Claude Platform workspace using Enterprise Frontier Safeguards (EFS, in beta). The setup page for your key's service says which identity that is. When the customer-managed key's calls are logged in AWS CloudTrail, you recognize it by two values: a `userIdentity.principalId` ending in `:anthropic-cmek`, and `915198916910` as the `userIdentity.accountId`.